No tool calls are lost when the worker in the claude-quickstarts `openshell/` sandbox demo logs `stream disconnected; reconnecting`, because it reopens its event stream and collects whatever it missed. The message is normal at two moments: roughly 10s after a sandbox starts, and immediately after `openshell policy update`. Each of those moments is a policy load, and dropping a sandbox's open connections on every policy load is the behavior of NVIDIA OpenShell.